A developer of a meeting-summary tool copied the error branches from a non-streaming Claude API call onto a new streaming one. The Python branches for `anthropic.RateLimitError` and `anthropic.EnforcedSpendLimitReachedError` never run when a summary fails partway through, and everything lands in the final `anthropic.APIStatusError` branch.

An error that occurs after streaming begins arrives as an error event inside the stream. Its HTTP status is either the stream's 200 or missing. For that reason, neither a branch for one status nor a branch for one error code's class catches it.

The fix is to check `error.type`, the field that names the kind of error. In the latest Python SDK, catch `anthropic.APIStatusError as e` and test `e.type`, for example `if e.type == "overloaded_error":`. The status and code branches are still useful for a request that fails before the stream starts.